Suppose a team wants to halve what a coding agent spends per attempt by turning effort down. One measurement on Anthropic's internal agentic-coding benchmark shows the price in accuracy: cost fell from $0.33 to $0.16 USD per attempt, roughly 48% of the starting figure, and the score fell from 77.8% to 62.7%. The runs took place on September 24, 2026, one attempt per task. They compared the default `high` effort with `medium` effort on Claude Sonnet 5.5.